**What Claude produces in a Claude Desktop organizing task**

In a desktop-organizing task started from Claude Desktop, Claude scans the desktop, assigns each file a category and builds a folder structure. One example run turned more than 180 scattered items into five folders: Screenshots, Photos, Videos, Documents and Projects. Progress updates appear while Claude works. At the end comes a summary of what changed, including a "Cleaned up" list. In that example the list recorded 3 empty junk files removed, 4 empty folders removed, and backup folders consolidated into Documents.